**Q: Our platform docs say Claude traffic goes through Bedrock's `InvokeModel`. I went to write `new MantleClient(...)` in PHP and a reviewer blocked it. What did I get wrong?**

You picked the client for the other Bedrock integration. In the Anthropic PHP SDK, `Anthropic\Bedrock\MantleClient` serves Amazon Bedrock `bedrock-mantle`. The class for the `InvokeModel` API is `Anthropic\Bedrock\Client`, which is the `bedrock-runtime` client.

The way you create it changes too. Instead of `new`, call one of its two static constructors, which are methods that you invoke on the class to get a client: `Anthropic\Bedrock\Client::fromEnvironment()` or `Anthropic\Bedrock\Client::withCredentials()`. Either one is a supported way to build the `bedrock-runtime` client.